`asset-comps/references/04-writing-style.md` is a file in Anthropic's GitHub repository anthropics/life-sciences that sets the writing style and citation standards for asset-comps analyses. It opens by telling Claude to "write in the style of an industry-trained analyst presenting the facts clearly and completely." Four habits follow from that instruction: lead each section with the finding, give exact figures with their comparator and population, say plainly what is unknown, and put comparisons in tables. The rest of the file covers how claims are cited.